Using the newest models with EU or US data residency on Vertex AI required a multi-region endpoint, according to the Claude Desktop release of 2026-07-14. That release, v1.21459.0, added support for two such endpoints in third-party (3P) deployments. Their names are `eu` and `us`.